MCP Tunnels gained API support in the `ant` CLI, Anthropic's command-line tool, with version 1.18.0. MCP stands for Model Context Protocol. The release is dated 2026-07-16, which places it after version 1.17.0 (2026-07-10, support for dreaming) and before version 1.19.0 (2026-07-22, Managed Agents additions including model effort).